`./setup.sh` is the first command in the development workflow of the Anthropic Computer Use Demo, the `computer-use-demo` project in the anthropics/claude-quickstarts GitHub repository. The script does three jobs: it configures a venv (a Python virtual environment), installs the development dependencies, and installs pre-commit hooks, which are checks that run before a Git commit. It comes ahead of the optional Docker image build and the `docker run` command.

```bash
./setup.sh  # configure venv, install development dependencies, and install pre-commit hooks
```